While proofreading a stock report, a copy editor notices the charts jump from the seventh to the ninth, and some have titles underneath while others have none. The quality checklist in the initiating-coverage skill, part of the equity-research plugin in Anthropic's anthropics/financial-services repository, sets one pattern for initiation reports. Every figure has a caption above it and a source line below it, in these forms:

```
Figure X - [Company] [Descriptive Title]
Source: [Specific sources with dates]
```

Figures are numbered sequentially (Figure 1, 2, 3 and so on) with no gaps, so her missing eighth number has to be fixed. Tables follow their own rule: each needs a header row with shading and a source line at the bottom.